**Q: Batch photo editing with the Adobe plugin for Claude: possible? Sample prompt?**

It is possible, according to the Claude marketplace listing for Adobe for Creativity, which includes "Batch edit your photos" among the plugin's uses. Batch editing means working on a group of photos in one request. The listing's sample prompt is:

"Batch edit these photos — make them warm, consistent, and cinematic."

The prompt describes the desired look with three ordinary adjectives and applies it to the whole set. This use is one case of a broader claim in the plugin's description, that users can edit multiple assets at once with the Adobe Creative Cloud tools for images, vectors, design, and video that the plugin brings together.